A guild leader in an online game sends questions to his Discord bot and cannot tell whether they arrived until a reply shows up. He would like the group's own mascot emoji to appear as a sign.

The `ackReaction` setting of the Claude Code Discord plugin, in Anthropic's claude-plugins-official repository, reacts to an inbound message on receipt as a "seen" acknowledgment. A Unicode emoji can be given directly, and an empty string turns the reaction off:

```
/discord:access set ackReaction 🔨
/discord:access set ackReaction ""
```

His mascot is a custom server emoji, so it requires the full `<:name:id>` form. To get the ID, he right-clicks the emoji and copies its link; the ID is at the end of that URL.